Five minutes is the length of each run, and editing the agent script cannot change it: the time cap and the starting position are set by the Minecraft bot and enforced by the leaderboard. Attempts are unlimited and each is posted, yet scores never add up across attempts, since the best run alone is counted. A run is launched with `python3 my_agent.py`, preceded by `source .venv/bin/activate` where setup made a `.venv/` directory. These terms govern runs in Anthropic's Agent Battle workshop.